A business school student is writing a case study on a listed company. She needs its revenue and debt figures, its past earnings, what analysts think of it, whether insiders have been buying or selling, and who runs it.

All of that falls under company fundamentals, the financial and corporate facts about a business, and the Twelve Data connector for Claude gives access to them. It covers income statements, balance sheets, cash flow, earnings history, analyst ratings, insider transactions and key executives. The student names the company and the item in plain English, such as its balance sheet or its key executives, and the connector selects the right endpoint and returns clean results. If she needs more depth, she should check her plan: extended fundamentals are one of the premium datasets that Twelve Data's paid plans unlock.